**Rewriting an older request body so that Claude Sonnet 5.6 accepts it**

A request that sets `temperature`, carries a thinking budget, and forces a tool has three settings that return errors on Claude Sonnet 5.6. The sampling parameter is deleted, forced tool use becomes `auto` with strict tools, and the budget becomes an effort level:

```json
{"model": "claude-sonnet-5-6", "output_config": {"effort": "medium"}}
```

If conversations were stored, only the account that produced them should replay them. These steps are common to migrations from Claude Haiku 4.5 and from Claude Sonnet 4, 4.5, and 4.6.